**Q: Storage control for Claude on Google Cloud's Agent Platform: what's enabled vs disabled?**

Both are values of `storage.type` in the body of the Claude API's beta endpoint Update Google-Managed Data Controls, `POST /v1/user_profiles/{user_profile_id}/providers/google/data_controls`. The `storage` field is a user profile's customer-owned storage control. Type `"enabled"` turns the control on, and it is also the type to send when you change buckets while the control is on. Type `"disabled"` turns the control off and removes every region's bucket:

```json
{"storage": {"type": "disabled"}}
```

While the control is on, at least one region needs a bucket. Omitting `storage` from the body keeps the control unchanged.